Every student in a differentiated math lesson, whatever the tier, finishes the worksheet with one open-ended question for reflection, such as "What strategy did you use and why?" The teacher plan has to show it too: each tier's Worksheet tasks line names the prompt, since any printed task left out of the plan is judged a failure. Claude keeps the text in `shared.reflect_prompt`, following rule R5 in the math reference of Anthropic's `k12-lesson-differentiation` skill.